A developer builds a mobile CI bot that triggers app builds. Claude often replies "Build started" and finishes its response, and the developer needs a rule for how long the bot stays alive afterward and when it may exit.

Anthropic's example Python loop for async tools on the Claude Messages API offers a model. An async call is one answered first with a `running` result and later with its outcome. When Claude ends its turn while a call is running, the loop waits up to 30 minutes for a running call to finish, and then sends the late results. If none finishes in that time, the loop ends. When Claude ends its turn with no call running, the loop ends too.

The 30 minutes is the example's own choice, since the API measures no timeout. The bot's limit should be longer than its slowest build takes.